**The 200K context window in Claude chat**

The 200K context window is the size that applies in Claude chat on paid plans (Pro, Max, Ultra, Team, Enterprise) to every model without a larger window. It lets Claude ingest 200K+ tokens, which is about 500 pages of text or more. The models with larger chat windows, and so outside this rule, are Claude Fable 5.2, 5.1 and 5; Claude Opus 5.5, 5, 4.8, 4.7 and 4.6; Claude Sonnet 5.5, 5 and 4.6; and Claude Haiku 5.5.